Ten to fourteen business days is the window in which the original sender of a DMCA takedown can sue and keep contested content offline; without a suit in that period, the content goes back up. That is how the takedown skill of the ip-legal plugin, published in Anthropic's claude-for-legal repository, explains the effect of a §512(g)(3) counter-notice. Because the claimant's next move may be a lawsuit, the skill treats the counter-notice as the last step ahead of litigation.